**Choosing between discovery and gcql-advanced in the groundcover plugin**

The groundcover plugin, found in the Claude plugin marketplace on claude.com, is meant for investigating production issues with authorized groundcover observability data and for composing advanced gcQL queries. Two of its components, `discovery` and `gcql-advanced`, cover different parts of that work, and two questions help separate them.

**Is the data itself still unknown?** If so, `discovery` is the match. It discovers groundcover fields, values, entities, metrics, and signal shape before a precise read-only query gets written. The plugin's listing recommends it for cases that include unfamiliar data, custom attributes, and infrastructure-specific telemetry.

**Is the query more than simple?** In that case `gcql-advanced` fits. It composes non-simple gcQL for the read-only public query tools that groundcover provides. Among its listed uses are multi-pipe queries, grouped aggregations, multiple aggregations, math, joins or subqueries, and post-aggregation filters.

| Situation | Component |
|---|---|
| The data is unfamiliar | `discovery` |
| Custom attributes are involved | `discovery` |
| The telemetry is infrastructure-specific | `discovery` |
| The query has multiple pipes | `gcql-advanced` |
| The query needs a join or subquery | `gcql-advanced` |
| A filter comes after an aggregation | `gcql-advanced` |

Both answers can be yes. Suppose an investigation needs a grouped aggregation over data that carries custom attributes. The custom attributes are a listed use for `discovery`, which is described as coming before the query is written, and the grouped aggregation is a listed use for `gcql-advanced`. The term "read-only" appears in both descriptions: for `discovery` it describes the query being prepared, and for `gcql-advanced` it describes the tools that the query is composed for.